**Why is `cleared_tool_uses` missing from one of my `applied_edits` entries?**

Check that entry's `type`, since it is probably a thinking edit. In the Claude API's context editing beta (header `context-management-2025-06-27`), each item in the response's `context_management.applied_edits` has a count field named for its strategy. Thinking block clearing (`clear_thinking_20251015`) reports `cleared_thinking_turns`, while tool result clearing (`clear_tool_uses_20250919`) reports `cleared_tool_uses`. Both report `type` and `cleared_input_tokens`.

```json
"applied_edits": [
  {
    "type": "clear_thinking_20251015",
    "cleared_thinking_turns": 3,
    "cleared_input_tokens": 15000
  },
  {
    "type": "clear_tool_uses_20250919",
    "cleared_tool_uses": 8,
    "cleared_input_tokens": 50000
  }
]
```

Branch on `type` before reading the count. If you want tokens cleared, `cleared_input_tokens` has the same name in both kinds of entry.